`workflow_run.phase_ended` has one more ID field than `workflow_run.phase_started` in Claude Managed Agents (beta). Both events include `workflow_run_id` and `workflow_run_phase_id`, and the ended event adds `phase_started_id` (Java `phaseStartedId`, PHP `phaseStartedID`, C# and Go `PhaseStartedID`). The started event fires as a workflow run enters one of its phases, and the ended event fires as the run leaves a phase. Both come through the session's stream when its agent has dynamic workflows turned on.